More than 60 EVM chains, among them Base, Optimism, Arbitrum, Polygon, BNB Chain and Ethereum, can be read by Claude through one endpoint rather than a separate one per network. The access is read-only. It comes from the Etherscan connector in the Claude marketplace, which obtains its onchain data by way of the Etherscan API V2.